openpyxl is the library that the tabular-review skill's Excel Output Spec (corporate-legal plugin, anthropics/claude-for-legal) tells Claude to use for the workbook when Claude in Excel / the Office agent is not available. Claude first checks whether it is present:

```
python3 -c "import openpyxl"
```

If the library turns out not to be installed, Claude is to offer to install it with `pip3 install openpyxl` or fall back to CSV output.